Allow "Always allow" for connector tools is the setting that determines whether members confirm connector writes in Cowork. A connector write is Claude, acting as the member, changing information in a connected application, for example by editing a page or filing a ticket. Unless this setting is on, a Cowork member still confirms each write, even when the connector has been granted write access.